**How to use the interface changes in Claude Code 2.1.234**

1. **Write prompts in markdown.** Your own prompts now render in the transcript the same way replies do, with highlighted code blocks, inline code and lists.

2. **Expect shorter session titles.** Auto-generated titles read as short, specific names such as "Login button bug", rather than sentences that restate the request such as "Fix the login button on mobile".

3. **Press Esc without losing a selection.** In fullscreen mode, Esc no longer clears a mouse text selection. It interrupts or dismisses as usual, and the selection stays highlighted.

4. **Bind a key to clear selections.** The new keybinding action `selection:clear` lets a key clear an in-app text selection. It works in the agents view too.

5. **Change rules while Claude works.** Open `/permissions` mid-work, and any rule change applies to the rest of the current turn. To add a directory during work, run this command:

   ```
   /add-dir <path>
   ```

   The fullscreen TUI (terminal user interface) opens six dialogs mid-turn: `/add-dir`, `/autocompact`, `/theme`, `/help`, `/config` and `/advisor`.

6. **Watch a GitLab merge request.** With a GitLab remote on the repository and an authenticated glab CLI, the footer and statusline show a badge reading MR !N in draft/pending/green states. The preceding release, 2.1.233, had already added merge request URL support to `--worktree` and to the `claude agents` view, which displays them as `!N`.

7. **Name the transcript directory, if you run a host.** Hosts that give each session its own config directory can set the optional `CLAUDE_CODE_PROJECT_DIR_NAME` environment variable to choose a short name for the per-project transcript directory.